**I made an admin key in our Claude for Government tenant and tried to pull cost numbers for all organizations, but I get a 403 that mentions `missing_scope` and `read:analytics`. What did I miss?**

Your key is missing the `read:analytics` scope, and the fix is to create a key with **Usage and cost reports** selected. That selection gives you a tenant usage key, a beta key that reads usage and estimated cost across organizations through the Analytics API.

1. In the tenant admin portal, go to **Settings > Admin API keys**.
2. Under **This key can read**, select **Usage and cost reports**.
3. Enter a name and click **Create key**.
4. Copy and store the key before clicking **Done**, since the full key appears only once.